Kwame is a data engineer with a large migration to finish, and his spending allowance for Claude is running low. His company manages access through the Claude apps gateway. Until now he has hunted through chat channels to work out whom to ask for more.

He can make the request from the place where he is already working. Claude Code 2.1.361, dated January 6, 2027, added the `/usage-credits` command in the terminal for asking a Claude apps gateway admin for a higher spend limit. In his Claude Code session he types:

```
/usage-credits
```

The command is a request to the admin, the person who runs the gateway, so Kwame is asking for a higher limit and not setting one himself. This use of the command concerns people whose spend limit comes from a Claude apps gateway.